A platform engineer already runs an OpenTelemetry collector and wants the spans from her company's Anthropic workspaces sent there, with the setup kept in code beside the rest of her infrastructure.

The Anthropic Terraform provider, which is in public beta, handles this with the `anthropic_beta_telemetry_destination` resource. It manages an OpenTelemetry destination, which consists of four things: an OTLP/HTTP endpoint, the request headers sent with every delivery to that endpoint, what the exported spans contain, and which workspaces the destination covers.

A destination belongs to an organization rather than to a single workspace. A workspace's spans go to every enabled destination that covers it. If she defines two destinations, both enabled and both covering the same workspace, each of them receives that workspace's spans.